**Q: How much do I lose in dollars if I forget the credit token on a retry? A concrete case would help.**

Take a request that reads 100,000 tokens from Claude Opus 5.5's cache, gets refused, and is retried on Claude Opus 4.8, where the prompt has the same token count. Forget the token, and those tokens are billed as 5-minute cache writes at $6.25 per million, or $0.625. Send the token from fallback credit (Claude Platform beta, `fallback-credit-2026-07-01`), and they're billed as cache reads at $0.50 per million, or $0.05. The gap is $0.575, all in USD.

Those totals cover only the cached tokens; the rest of the retry is priced as usual. Other models have other rates, so redo the math for your fallback model.